**Questions and answers: product and metadata tools in the Chargebee plugin for Claude**

*What is the Chargebee plugin?*
It is an entry in the Claude marketplace that links Claude to live data in a user's Chargebee account, covering customers, subscriptions, invoices and payments. Its tagline reads "Live billing intelligence for your revenue team".

*How many product lookup tools does it have?*
The plugin has eight, and every one carries the prefix `products_lookup-`.

*Which of them are named for plans and addons?*
Four are. Plans have `products_lookup-search_plans_tool` and `products_lookup-retrieve_plan_tool`. Addons have the matching pair, `products_lookup-search_addons_tool` and `products_lookup-retrieve_addon_tool`.

*Which are named for items and item prices?*
The other four are. Items have `products_lookup-retrieve_item_tool` and `products_lookup-list_items_tool`. Item prices have `products_lookup-retrieve_item_price_tool` and `products_lookup-list_item_prices_tool`.

*Is there a pattern in these names?*
Plans, addons, items and item prices each have one "retrieve" tool. The second tool is a "search" tool for plans and addons and a "list" tool for items and item prices.

*Does the plugin include tools for metadata?*
Yes, it has two, both under the `data_lookup-` prefix. One is named for filter conditions: `data_lookup-get_filter_conditions_metadata_tool`. The other is named for response fields: `data_lookup-get_response_field_metadata_tool`.

*Is the prefix singular or plural?*
The product prefix is plural, `products_lookup`, while the metadata tools use `data_lookup`.